# Comparison: ways to give the Claude Security GitHub Action model access

The Claude Security plugin's GitHub Action (`anthropics/claude-plugins-official/plugins/claude-security`) needs a credential for its model requests. The routes differ in their inputs.

| Route | Inputs |
| --- | --- |
| Claude API key | `anthropic_api_key` |
| Workload identity federation | `anthropic_organization_id`, `anthropic_federation_rule_id`, `anthropic_service_account_id`, `anthropic_workspace_id` |
| Model gateway | `model_base_url`, `model_auth_token` |
| Gateway, Amazon Bedrock protocol | also `use_bedrock: "true"`, `aws_region` |
| Gateway, Google Cloud protocol | also `use_vertex: "true"`, `vertex_project_id`, `vertex_region` |
| Gateway, Microsoft Foundry protocol | also `use_foundry: "true"` |

A Claude subscription token is not among the options, because the action does not take one. Anthropic recommends federation over an API key because it keeps no secret in the repository.

The gateway route has conditions of its own. `model_base_url` is the gateway's https URL, and `model_auth_token` comes from a secret such as `MODEL_GATEWAY_KEY`, whose key should be able to make model requests and nothing else. The gateway has to meet Claude Code's requirements for gateways, and it has to route both the aliases and the models listed for cloud-provider setup.

Google Cloud differs from the other protocols in two ways: the gateway URL ends in `/v1`, and `model_auth_token` is required. For another provider the token can be left out, in which case the provider's credential is sent to the gateway.

The place where a base URL is set matters too. When `model_base_url` is not given, a base URL in the job's environment or in a Claude Code settings file can fail the job.